**Worked example: routing seat questions to a help desk**

Dana is the Primary Owner of a company's Claude Team plan, and members keep emailing her about seats. She decides to set an internal help contact, the person or team inside an organization whom members contact about access, seats and managed features. The setting is available on Team and Enterprise plans to Primary Owners and Owners.

Her first idea is to paste the web link to the IT ticket portal. That won't do, since the contact must be an email address and not a link. The IT help desk has a shared inbox, helpdesk@example.com, and shared inboxes are allowed. The address contains no accented or non-Latin characters, which would also have ruled it out.

In the Internal help contact section, Dana enters helpdesk@example.com in Email and "IT Help Desk" in Name (optional). She knows that saving sends no confirmation email, so she rereads the address letter by letter first. Then she clicks "Save changes."

On her own account page the contact is absent, because a Primary Owner doesn't see it there. She asks a colleague, Luis, to look. In Settings > Account he finds "Your organization's help contact", with helpdesk@example.com and the name IT Help Desk.